**Q: Am I right that the competitor research in Adspirer Marketing Analytics relies on public ad libraries?**

You are right. The `adspirer-analytics-competitor-research` skill in the Adspirer Marketing Analytics plugin for Claude researches the ads competitors are running, and it draws that information from public ad libraries. The name covers only half of its job, because the same skill also finds wasted ad spend. Its description says to use it when someone asks where budget is wasted, or which keywords, placements or audiences spend without converting. One skill thus handles both the search for waste and the look at competitors' ads.